**We use Claude Opus 5.6 on Google Cloud and want fast mode. Can I budget with Anthropic's $8/$40 rates?**

That depends on which Google Cloud offering you use, because there are two.

On Claude Models on Google Cloud (Anthropic managed), yes. Anthropic's fast mode prices for Claude Opus 5.6 apply there: $8 per million input tokens and $40 per million output tokens.

On Claude Models on Google Cloud (Google managed), Google Cloud sets fast mode prices, including the one for Claude Opus 5.6. Take your numbers from Google's price list: https://cloud.google.com/vertex-ai/generative-ai/pricing#claude-models

Fast mode is the premium-priced option that provides up to 2.5x higher output tokens per second.